Mei is a freelance developer finishing an agenda timer that runs in Zoom meetings. Her ID and secret are filled in, but two settings remain blank: one asks for an address, the other for a secret string. She needs to know what goes in each.

The Zoom plugin's in-meeting apps guide, part of the anthropics/knowledge-work-plugins repository, defines both. `ZOOM_APP_REDIRECT_URI` is the app's server URL plus `/auth`, so Mei takes the address of her own server and appends that path. `SESSION_SECRET` is a random string used for cookie signing, so she supplies a random value. Neither is described as coming from the Marketplace App Credentials; the guide gives that origin to `ZOOM_APP_CLIENT_ID` and `ZOOM_APP_CLIENT_SECRET`.